**Three organizations, three enablements**

Consider an account that holds three organizations, only one of which has had its data arrangement turned on. The other two are not covered until the Anthropic account team enables it for each of them, and the same step is needed for any organization created later. This one-at-a-time rule is how zero data retention (ZDR, in its Legacy ZDR form) works on Claude Platform on AWS, on Claude Models on Google Cloud (Anthropic managed), and on the Claude API.